Step 1 of the Apollo plugin's enrich-lead skill is titled "Parse Input". It tells Claude to extract every identifier available in what the user provided: first name and last name, company name or domain, LinkedIn URL, email address, and job title. The job title has a particular role, since the skill says to use it as a matching hint.